OTel tracing on Claude Platform, short for OpenTelemetry tracing, lets each Claude request show up within the traces of the application that made it. There the request is linked to the user or the feature that sent it. A trace is the full record of one request through a system, so the call to Claude can be read in the context of the application's own records. The Claude API and the Anthropic SDK both produce such tracing.